A Skill (from Claude's Agent Skills feature) and a prompt deliver guidance in different ways. A prompt is a conversation-level instruction, suited to a one-off task. A Skill, which is a reusable package of instructions and resources, loads on demand. Because it is pulled in when needed, the developer is spared from restating the same guidance in each new conversation with Claude.